**Reference table: four healthcare companies and their stated views of Claude**

Anthropic's healthcare solutions page, under the heading "Powering leading healthcare organizations", quotes executives from its customers. The table summarizes four of them.

| Company | Speaker | Role | Theme |
|---|---|---|---|
| Qualified Health | Justin Norden, MD | Co-founder | Safety foundations |
| Elation Health | Kyna Fong | CEO and co-founder | Performance plus trust |
| Carta Healthcare | Andrew Crowder | VP of Engineering | Deployment via Amazon Bedrock |
| Pair Team | Neil Batlivala | CEO | Faster software, autonomous agents |

**Notes on each entry**

Norden called safety non-negotiable in healthcare and said, "Anthropic has been a clear leader in building models with strong safety foundations."

Fong gave two reasons for Elation Health's choice of Claude: the strength of the model and the reputation for responsible AI. "That balance of performance plus trust was a decisive factor," she said.

Crowder spoke about how the models reach production. Carta Healthcare implemented Anthropic models through Amazon Bedrock, which he said allowed rapid and secure deployment of the newest models. According to him, that unlocked the company's hybrid intelligence AI system for clinical data abstraction, the work of drawing data from patients' medical records.

Batlivala opened with Pair Team's aim: "we're building the safety net of the future." He said Claude is speeding up the design and shipping of software across healthcare and public assistance while shaping the company's architecture toward fully autonomous agents. In his account, this is what lets Pair Team scale high-quality care management to millions of people historically left out.